**`remoteControlAtStartup` in Claude Code**

`remoteControlAtStartup` is a Boolean Claude Code setting for Remote Control auto-connect. With `true`, Claude Code connects Remote Control automatically when each interactive session starts, depending on where you set the key: a `true` in project or local settings is ignored. With `false`, Claude Code waits for the `/remote-control` command. Left unset, the auto-connect default applies. In `/config` the setting appears as **Enable Remote Control for all sessions**.

```json
{
  "remoteControlAtStartup": true
}
```